An online furniture retailer is writing an inventory of which Anthropic features apply to its shopping assistant. The assistant sends every request to Claude through Google's managed offering, and the team is also setting up Enterprise Frontier Safeguards (EFS), the beta feature that stores encrypted copies of covered prompts and responses in the customer's Cloud Storage buckets. A developer ticks every feature on the list, reasoning that whatever exists for Claude must apply everywhere.

One tick is wrong. Access Transparency does not cover requests to Claude Models on Google Cloud (Google managed). Because the retailer's traffic goes through that Google-managed route, those requests fall outside Access Transparency.

The inventory should therefore list the two features separately: EFS is available on Google Cloud's Agent Platform through the Anthropic account team, while Access Transparency is marked as not covering these requests.